MTok stands for million tokens and is the unit for Claude API prices, so $5 / MTok means $5 for each million tokens. Base input and output prices for the latest models, per MTok, are:

- Claude Haiku 5.5: from $0.10 input, from $0.50 output
- Claude Sonnet 5.6: $2 input, $10 output
- Claude Opus 5.6: $4 input, $20 output
- Claude Fable 5.2: $8 input, $40 output